**Admin page or personal settings for the tunnel login test?**

*Owner here, Claude Enterprise. Added the custom connector for our tunneled MCP server under Organization settings > Connectors. Is the OAuth test in there as well?*

No, those are two different places in claude.ai. **Organization settings > Connectors** is where an Owner or Primary Owner adds the connector and, if needed, turns on **Tunnel OAuth configuration**. To test the sign-in, open your own connector settings in claude.ai and connect the connector from there. Use a device that can reach the authorization server's authorization endpoint, since your browser is what calls it. Sign in and approve access, and the connector should show as connected. When it doesn't, match what you see to the sign-in troubleshooting entries.